# Preserved thinking ties reasoning to its prefix

Preserved thinking on Claude Platform binds every thinking block to the content that preceded it. When the block is sent back to a model such as `claude-sonnet-5-6` or `claude-mythos-5-2`, a prefix check confirms that this earlier content is unchanged. The check fails if code altered something ahead of the block after Claude wrote it, or if a thinking block lying between others was omitted or moved. A failure produces a 400 error stating that the block "is bound to a different conversation".